**Q: Does Claude Code's sandbox still ask about the same host on every single connection? I clicked "Yes" so many times during one build that I gave up on it.**

It stopped doing that in Claude Code 2.1.191 (June 24, 2026). That release improved the sandbox network permission dialog, the prompt that asks whether to allow a connection to a host. Hosts that you allow with "Yes" are remembered for the rest of the session, where earlier versions re-prompted on every connection.

Note the scope of the change. The approval is remembered for the host that you allowed, and it lasts for the remainder of that session. If you still get repeated prompts for one host within a session, check `claude --version` to see whether you are on something older than 2.1.191.